**Code review: adding a sign-up bonus rule to a moderation ruleset**

Context: a Python project built on the Claude Cookbook guide "Content policy enforcement with Claude" (August 13, 2026). The policy, which is synthetic, gains one sentence. The submitted change:

```python
addition = compile_single_rule(
    "Sign-up bonus offers greater than $1000 must be flagged for review, "
    "and in New Jersey they are blocked outright.",
    active,
    schema,
    context_schema,
)
active["rules"].append(addition["rules"][0])
```

**Keep: the call itself.** `compile_single_rule` is meant for policy changes that arrive as one plain-English sentence. It compiles against the schema, reuses the existing derived (model-judged) fields of `active` where they fit, and validates through the same repair loop as a full compile.

**Fix 1: only the first rule is taken.** A single sentence can properly yield several rules, and the compiler's prompt forbids collapsing or dropping any part of it. This sentence has two parts: flag such bonuses generally, and block them in New Jersey. Indexing `[0]` throws one away.

**Fix 2: the ruleset is edited in place.** Additions belong in a new version of the ruleset, with the derived fields merged too.

**Fix 3: the merged result is never checked.** `validate_document` is static and returns problems keyed by rule id. It catches invented fields, values outside an enum, and context keys such as `state` placed inside a rule's `when`.

Suggested replacement for the last line:

```python
active_v2 = {
    "derived_fields": {**active["derived_fields"], **addition["derived_fields"]},
    "rules": active["rules"] + addition["rules"],
    "uncompilable": active.get("uncompilable", []),
}
assert not validate_document(active_v2, schema, context_schema)
```